How does a customer-paid request show up if it ends up inside a message batch on the Claude API? It's refused, because batches can't charge a customer's Claude organization under Linked billing, the beta feature of Claude Platform OAuth for customer-paid usage. The refusal is recorded on that one request. When you read the batch's results, look for a result of `errored` with an `invalid_request_error`.